**`security-patterns.yml` and `security-patterns.json`**

`.claude/security-patterns.yml` and `.claude/security-patterns.json` are alternatives to `.claude/security-patterns.yaml`, the file that adds custom rules to the per-edit string match in Claude Code's security-guidance plugin. All three use the same schema. The JSON form works on any Python install. The two YAML forms require PyYAML to be importable, and the plugin does not install PyYAML for you.

```json
{
  "patterns": [
    {
      "rule_name": "internal_api_key",
      "substrings": ["sk_live_", "AKIA"],
      "reminder": "Hardcoded API key prefix. Load credentials from the secret manager."
    }
  ]
}
```